An administrator hands the developer of a dog-walking scheduler two strings: a secret key covering the whole organization and an ID that starts with `wrkspc_`. Unsure how they relate, he joins them with a colon, like a username and password, and stores the result as a single credential.

In raw HTTP calls to the Claude API, the two values travel in separate headers. `x-api-key` holds the API key alone and handles authentication. `anthropic-workspace-id` holds the workspace ID, which a key scoped to the whole organization requires.

```bash
curl https://api.anthropic.com/v1/messages \
  -H "Content-Type: application/json" \
  -H "x-api-key: $ANTHROPIC_API_KEY" \
  -H "anthropic-version: 2026-10-21" \
  -H "anthropic-workspace-id: wrkspc_..." \
  -d '{"model":"claude-opus-5-6","max_tokens":16000,"messages":[{"role":"user","content":"Write a walk confirmation for a beagle named Pip."}]}'
```

Keeping the values apart also lets him omit the workspace ID when he must: Admin API requests refuse `anthropic-workspace-id`.